# Questions after updating to Claude Code 2.1.285

**I'm on Windows, and the `env` in my project settings stopped setting `SystemDrive`. Why?**
Claude Code 2.1.285 stopped project and local settings from setting that environment variable through `env`. The same holds for `ALLUSERSPROFILE` and the `CommonProgramFiles` variables. Move them to user settings or managed settings.

**I typed `/config chrome=true` and was sent somewhere else. Is that expected?**
Yes. The command used to enable Claude in Chrome by default, and the release changed it to point you to the /config panel. Turning the feature off works as before: if it was on, `/config chrome=false` disables it.

**`/ultrareview` refused my checkout and mentioned a symbolic ref. What happened?**
On macOS and Linux, the review command leaves symbolic refs (git references that point to other references) out when it uploads a local checkout. If the current branch is itself a symbolic ref, the checkout is refused, and an explanation is given.

**Do the start-up model checks on my provider look like other Claude Code traffic?**
On Bedrock, Vertex and Mantle, the model checks that run at start-up were changed in 2.1.285 to identify themselves as Claude Code, the way other Claude Code requests do.

**A teammate's seat doesn't include Claude Code. Can they send Claude direct messages in Claude Tag?**
They can if they are on an Enterprise plan with a Standard or Usage-Based Chat seat and also have Cowork. The 2.1.285 release added direct messages for those members and dropped the requirement for a seat that includes Claude Code.